Claude Opus came out consistently ahead when Simon Last's team at Notion tested multiple providers for Notion's AI features, according to Anthropic's case study, which gives no version number for this evaluation. The criteria that mattered most were reasoning, instruction-following and tone. Last, the Notion co-founder leading its AI efforts, said that in one-click skills certain tasks like writing and editing were better served by Anthropic's models, and concluded: "Ultimately, we found Claude to be the best across the board."